Dictation in Claude for iOS and Android supports these languages, with all except English in beta: Amharic, Arabic, Armenian, Assamese, Belarusian, Bengali, Bosnian, Bulgarian, Cantonese, Catalan, Chinese (Mandarin), Croatian, Czech, Danish, Dutch, English, Estonian, Finnish, French, Galician, German, Greek, Gujarati, Hebrew, Hindi, Hungarian, Indonesian, Italian, Japanese, Kannada, Kazakh, Korean, Latvian, Lithuanian, Macedonian, Malay, Malayalam, Marathi, Norwegian, Persian, Polish, Portuguese, Punjabi, Romanian, Russian, Serbian, Slovak, Slovenian, Spanish, Swahili, Swedish, Tagalog, Tamil, Telugu, Thai, Turkish, Ukrainian, Urdu, Uzbek, and Vietnamese.